**Q: Minimum arguments for `anthropic_beta_claude_tag_bundle_target`?**

Two, both of type String. In the Anthropic Terraform provider (`anthropics/anthropic`), this data source represents one Bundle attached to one Slack channel or one Slack workspace, and it requires:

- `bundle_id`: the Bundle's identifier, starting with `capp_`.
- `target_id`: the identifier of the Bundle Target (the attachment itself), starting with `btgt_`.

```hcl
data "anthropic_beta_claude_tag_bundle_target" "example" {
  bundle_id = "capp_..."
  target_id = "btgt_..."
}
```

Replace the two placeholder values with real identifiers. The only other argument you can set is `betas`, which is optional. Every remaining attribute is read-only.